**Claude's open-tabs and terminal-command tools in VS Code**

Claude's tools in VS Code for listing the user's open tabs and for reading recent terminal commands became available in more setups with Claude Code 2.1.353 (December 18, 2026). Both began to work with telemetry off. Only the first, the one that lists open tabs, was also extended to Bedrock, Vertex and Foundry.